Surveying 30 systems in a portfolio sweep starts 30 agents, one per system, so Claude states the count to the user before launching them. The list of systems has to be gathered up front, since the script cannot read the filesystem, and it is handed over in the `systems` argument alongside `parentDir`. The workflow that receives them is `code-modernization:modernize-portfolio-assess`, which the `modernize-assess` command of Claude Code's code-modernization plugin calls through the Workflow tool. An unrecognized name is replaced by `scriptPath: "${CLAUDE_PLUGIN_ROOT}/workflows/portfolio-assess.js"`. Should the Workflow tool be unavailable, Claude builds each system's row directly.